**Third-party plugin names showing up in Claude Code cost data**

Leaving `OTEL_LOG_TOOL_DETAILS` unset does not guarantee the `"third-party"` placeholder on Claude Code v2.1.348 and later: the real names of third-party plugins and their skills can reach the OpenTelemetry metric `claude_code.cost.usage`. Setting the variable to `0` hides them in both affected attributes.

```bash
export OTEL_LOG_TOOL_DETAILS=0
```

One of those attributes is `skill.name`. The other identifies the plugin behind an active skill, a subagent, or a `$.model` call, shows official-marketplace plugins by their real names, and is called `plugin.name`.